CGI is the approach that Anthropic's `k12-lesson-plan-creation` skill names for K–2 math lessons where Illustrative Mathematics is not confirmed. The Explore phase must include at least one start-unknown and one change-unknown problem. For add/subtract story-problem standards, the problem set spans all four situation types: add-to, take-from, put-together/take-apart and compare. The exit ticket must target start-unknown or change-unknown, and no strategy is modeled before students make an attempt. The visual model students use (tape diagram, number bond, drawing) appears in the materials themselves, on the worksheet or anchor chart, not as an offer.